**Allowing a piped command for the whole session after auto mode blocks it**

*Question:* When Claude Code's auto mode blocks a command containing a pipe or `&&`, I can only approve it once, so I keep approving the same thing. Is that still the limit?

*Answer:* No, that limit was lifted. Claude Code 2.1.348, released December 15, 2026, improved the prompt that appears after auto mode blocks a command. Commands with pipes or `&&` became eligible to be allowed for the session, not just once. The next time the prompt appears for such a command, choose to allow it for the session. If you still only get the one-time choice, run `claude --version` to see whether your install predates 2.1.348.